An administrator at an insurance company on a Claude Enterprise plan wants only the training team to make animated explainers. She gave their role access and left the company-wide switch off so nobody else would get it. The training team still can't start one.

The company-wide switch is the blocker. Animated explainers come from the Motion (beta) template for Claude artifacts, which is off by default on Enterprise plans. A feature's organization setting must be on before custom roles can control per-user access, even if only some users need it. When a feature is off at the organization level, no one can use it regardless of role.

She should turn on Motion under Templates in Organization settings > Artifacts, then use custom roles to grant the Motion capability only to the training team.